# Spot the error: four lines from a Claude Tag team wiki

Each statement below was written about the Claude Tag API, a beta for Claude Enterprise organizations only. Each contains a mistake; the correction follows it.

**1. "In C#, set `guestPolicy` and `replyMode`; Go uses `environmentID`."**

Those spellings belong to other SDKs. C# and Go use `GuestPolicy`, `ReplyMode` and `EnvironmentID`, along with `Enabled` for `enabled`. Java and PHP share `guestPolicy` and `replyMode` but split on the environment: Java writes `environmentId` and PHP writes `environmentID`.

**2. "To switch Claude off in a channel, send this."**

```json
{"settings": {"enabled": null}}
```

A `null` clears the channel's value so that it inherits again. The nearest level with a value then decides, and if neither the workspace nor the organization's Slack defaults sets one, `true` applies. Sending `false` turns Claude off; omitting the key changes nothing.

**3. "Clearing `guest_policy` removes any guest policy from the channel."**

Clearing removes only the channel's own object. The setting, labeled **How should Claude work in channels with guests** in claude.ai, then comes from the workspace or the Slack defaults, and `{"type": "restrict"}` applies when no level sets it. A policy for what Claude does while a Slack guest is present always results.

**4. "Send `reply_mode` as `null` and the channel picks up the workspace's mode, like any other setting."**

The reply mode (**How Claude participates** in claude.ai) is the exception on both counts. Only the channel's own value applies, with `null` reported when the channel stores none, and sending `null` for it follows its own rules. A restricted pool in `environment_id` is the other case where the general `null` rule gives way to separate rules.